Appointment lookups at a veterinary clinic sit unanswered for ages, though the assistant is visibly busy with other chores. The clinic's server has no open connection to the session. It learns about tool calls only from webhooks, an arrangement that dates from before the team enabled async tools in Claude Managed Agents (beta, header `managed-agents-2026-04-01`).

Async tools let the agent continue working while its tool calls run, so the session stays `running` while other work goes on. An idle event or a webhook for a given call might therefore never come. The developer has two ways to find those calls. One is to keep an event stream open and act on each call's event, such as `agent.custom_tool_use`, when it arrives. The other is to list the events of sessions that are `running` too, not only of sessions that went idle.